**Text-block reminder: position, history and model limit**

The text-block reminder is how a per-turn note is sent on the Claude API when the beta `mid-conversation-system-clear-at-2026-08-21` is not in use. It is a `text` block inside the user message, placed after that message's `tool_result` blocks. Previous reminders are left exactly as sent. On models with preserved thinking, such as Claude Fable 5.2, the model acts on the newest reminder, and leaving the others alone keeps replayed `thinking` blocks matched to their conversation. On Sonnet 5.5, this form should also not accompany every tool result.